The help desk at a mid-sized insurer wants an automated assistant in Zoom chat that announces new tickets and reacts when staff interact with it. Wen, the developer assigned to it, needs the sequence of calls.

This is a bot-type Zoom Team Chat integration, which uses the Chatbot API and posts messages as a bot. The Team Chat get-started guide in the Zoom plugin, from Anthropic's knowledge-work-plugins repository, lays out the work. Wen first gets a token with `grant_type=client_credentials`, sending that request to `https://zoom.us/oauth/token`. Messages then go out through this call:

```
POST /v2/im/chat/messages
```

Because the help desk also wants the assistant to handle interactions, Wen adds a webhook endpoint for interactive events. The guide points to `examples/chatbot-setup.md`, `concepts/webhooks.md` and `references/message-cards.md` for further detail.